Maya is prototyping a meal-kit substitution advisor and has the Docker Compose development stack for self-hosted Claude Managed Agents running on her laptop. Her `ant` commands keep reaching the hosted service, and she assumes her Claude API key is the credential to use.

Two environment variables redirect the `ant` CLI to her own server, and without them `ant` calls the hosted service. She opens a second terminal in the release's `compose` directory, where `.env` lives, and runs:

```bash
export ANTHROPIC_BASE_URL=http://127.0.0.1:8400
export ANTHROPIC_API_KEY=$(grep '^CMA_SERVER__API_KEY=' .env | cut -d= -f2)
```

Despite its name, `ANTHROPIC_API_KEY` in this terminal must hold the server API key, `CMA_SERVER__API_KEY`, which is the key that applications send to the self-hosted server. The Claude API key is a different secret that the server uses for its model calls. Maya keeps `docker compose` commands out of this terminal.